A craft brewery's batch assistant groups its notes into folders such as `/memories/batches/porter`. Its home-made handler rejects any command aimed at a folder, so retired recipes never get cleaned up.

With the Claude API's memory tool (the client-side tool in which Claude, here `claude-haiku-5-5`, requests file operations and the application runs them), the right reaction to a directory depends on the command:

| Command | Given a directory path |
|---|---|
| `delete` | Remove the directory and all its contents, recursively |
| `rename` | Rename the directory |
| `str_replace` | Return a "file does not exist" error |
| `insert` | Return a "file does not exist" error |

So deleting `/memories/batches/porter` takes every file inside it, whereas an `insert` at that path should get `"Error: The path /memories/batches/porter does not exist"`. One exception applies: `delete` and `rename` should be rejected when they target the `/memories` root itself.